**Q: We've used Roboflow for a while. If we connect Claude through the marketplace plugin, what device-related tools does it list?**

The Roboflow plugin's listing in the Claude marketplace names twelve tools that start with `devices_`. Grouped by the words in their names, they are:

- **General:** `devices_create`, `devices_get`, `devices_list`
- **Configuration:** `devices_get_config`, `devices_get_config_history`, `devices_get_default_config`, `devices_update_config`
- **Events, logs and telemetry:** `devices_get_events`, `devices_get_logs`, `devices_get_telemetry`
- **Streams:** `devices_streams_get`, `devices_streams_list`

Ten of the twelve names contain `get` or `list`, and the other two are `devices_create` and `devices_update_config`. Device tools are the largest group on the listing, which also shows agent, annotation and auto-labeling tools, along with `image_upload` and `async_tasks_get`.